Family history researchers feed a genealogy assistant long lists of old archive links, many of them dead. The developer assumed some built-in ceiling would stop a run from retrieving pages endlessly.

Claude's web fetch tool has no default limit. In the Messages API, the `max_uses` parameter sets one, capping the number of fetches in a single turn:

```python
tools=[{"type": "web_fetch_20250910", "name": "web_fetch", "max_uses": 10}]
```

Failed fetches count against the cap, so ten dead links use it up just as ten good ones do.

One exception matters for long jobs. With Resumable Messages, which are in beta, a turn resumed with a resumption token has `max_uses` applied to each request instead of the whole turn, so the total can exceed the number set. Claude Managed Agents offers web fetch without `max_uses`.